**Carrying guidelines and memory over to the next law firm review**

After one outside law firm has been reviewed in Claude Cowork, another review follows, and it needs the same billing guidelines, instructions and memory. All three can remain attached from one firm review to the next. The step that does this is taken in the Claude desktop app: once the working folder has been selected with Add folder, the user saves it as a project.